**Do teammates respect `--setting-sources`?**

*Last time I tried Claude Code agent teams, I launched the lead with `--setting-sources` to limit which settings load, and the teammates in split panes ignored it. Is that still how it works?*

No, that was the behavior of older releases. Before Claude Code v2.1.281, teammates in split-pane display mode, each running in its own pane, loaded all settings sources. From v2.1.281 on, they follow the same rule as the rest of the team: when the lead (the coordinating session) starts with `--setting-sources`, teammates draw on that same narrowed list of sources. If you still see split-pane teammates reading everything, check whether your version predates v2.1.281. Agent teams remain experimental and are disabled by default.